# Help desk troubleshooting: Claude for Microsoft 365 sign-in

Use this entry when members sign in from the Claude add-in in Excel, PowerPoint, Word, or Outlook to an organization managed in the Enterprise Admin Console.

**No browser page appeared after "Log in".** The member should select "Continue in browser". The add-in also shows a code, which the page either displays for confirmation or asks the member to enter before selecting "Connect".

**The browser's code doesn't match the add-in's code.** The member closes the page without connecting and reports it to the admin.

**The member is unsure which organization to pick.** The right one has "Enterprise 3P" under its name, and any Claude sign-in prompt should be answered with the work email.

**"Authorizing for" names something else.** "Authorize" must wait. The member selects "Switch organization", chooses the correct organization, and then authorizes. When switching isn't possible, they select "Decline", log out of claude.ai in that browser, and log in again with their work Claude account.

**"Use your Microsoft account" appears above the connection form.** This concerns Foundry or a gateway with Microsoft sign-in, where the add-in uses the work account signed in to Office. The button shows when that sign-in is available but the add-in couldn't sign in or renew the token by itself, so the member selects it. If the button is absent or fails to connect, they enter the admin's token or key and select "Continue". Microsoft sign-in shouldn't be relied on in Excel, PowerPoint, or Word on the web.

**"Claude isn't available for your organization here".** Members see this after an admin turns off "Allow sign-in from the Claude add-in" on the Office Agents page and selects "Save changes". Check that switch.